**Need a mock payload for unit tests: subagent waiting on the client in Claude Managed Agents. Exact shape?**

On the primary thread (the session-level stream), a blocked subagent appears as a `session.thread_status_idle` event. For an agent named `code-reviewer`:

```json
{
  "type": "session.thread_status_idle",
  "id": "sevt_01ABC...",
  "session_thread_id": "sthr_01DEF...",
  "agent_name": "code-reviewer",
  "stop_reason": {
    "type": "requires_action",
    "event_ids": ["sevt_01XYZ..."]
  }
}
```

The top-level `id` belongs to the idle event itself, `session_thread_id` identifies the subagent's thread, and `agent_name` names the agent. Inside the `stop_reason` object, `type` is `requires_action` and `event_ids` is an array holding the IDs of the pending events. Your tests should also cover this event arriving before the events it lists, which can happen. Session threads are in beta.